**Six years, and what overrides it**

Six years from capture is how long the Compliance API stores local session content, meaning Claude Enterprise conversations on users' machines, when nothing else applies. That default is not used in organizations with HIPAA readiness enabled. An organization that limits retention for projects or artifacts alone sees no change to local sessions. A finite limit for chats or for all data does take over, longer or shorter, if the organization that ran the session set it. The setting is the custom conversation retention period, found in claude.ai under Organization settings, Data and privacy.